When work in a Claude Code session is still in progress, it can be captured on a web page that keeps pace with it. That page draws on the full session context, is interactive, and updates as the session moves forward. Anthropic calls this kind of page an artifact, and it introduced the capability for Claude Code in beta on June 18, 2026.